The initiating-coverage report template in Anthropic's anthropics/financial-services repository embeds three charts in its investment thesis pages. The TAM Growth Chart is a stacked area chart of how the market size evolves and the company's opportunity within it. The Competitive Positioning Matrix is a 2×2 chart comparing the company with competitors on key dimensions. The Margin Expansion Pathway is a waterfall or line chart that shows the path to margin improvement.